Cluster access is all that a cinema chain's developer has lined up for tonight's certificate swap on the link between Claude and the showtime database. That isn't enough to replace the certificate authority (CA) of a Claude Enterprise MCP tunnel, because part of the work happens in claude.ai and needs an Owner, meaning someone with the Owner or Primary Owner role.

The Owner goes to **Organization settings > Tunnels** (https://claude.ai/admin-settings/tunnels), opens the tunnel's page, checks what is listed under **Certificates**, and creates any setup token under **Setup tokens**. The developer brings the rest: a terminal with OpenSSL 3, and access to each install of the tunnel. Because the chain deploys with Helm, `helm upgrade` also requires the chart version and digest, taken from the team's records or recovered. The tunnel must have room for one more CA under its limit of two.